**Questions and answers on the Kowalah plugin and its buyer audit**

*What is Kowalah, and who is it for?*
It is a plugin in the Claude marketplace on claude.com. The listing addresses it to leaders of marketing teams who are rebuilding the way their team works.

*What does a leader begin with?*
According to Kowalah's listing, the starting point is a reference process for the leader's function. KPIs, or key performance indicators, and sourced benchmarks come with it, so the leader can see what good looks like.

*What does the plugin include?*
There is a connector named Kowalah, which connects to mcp.kowalah.com. There are also skills, among them buyer-enablement-tools, campaign-planning, churn-reduction, content-production, customer-advocacy and customer-interviews.

*Which skill looks at buyers before they make contact?*
That is buyer-enablement-tools. Its description begins with a two-part question: "What do buyers find and use before they talk to us, and what can we give them to make the case internally?" The first part concerns what prospective buyers come across on their own. The second concerns what the company can hand them so that they can argue for the purchase inside their own organisation.

*What is a buyer experience audit?*
It is the review that buyer-enablement-tools runs. The audit looks at what is said in places that include these four: AI assistants, search, review sites and communities. A marketing leader who wants to know what a buyer meets before a first conversation with the company would use this skill.